**Decision guide: choosing a skill in Google Merchant Center by Markifact**

The Google Merchant Center by Markifact plugin for Claude divides its work among task-specific skills. These questions lead to the skill that fits a given job.

*Is it unclear which account or which skill applies?* Begin with `google-merchant-center`. This skill starts any Google Merchant Center task through Markifact. It is used to pick the Merchant Center account and to find the right skill, for example the one for disapprovals, for products, or for promotions and shipping.

*Has a product been disapproved or limited?* Choose `google-merchant-center-disapprovals`, which finds and fixes disapprovals. Item issues and account-level problems also belong here, as does the question of which countries each issue affects.

*Does product data need to change?* Adding, updating and removing products is the job of `google-merchant-center-products`. Its scope includes titles, prices, availability and identifiers, along with regional and local inventory.

*Is the task about an offer, delivery or returns?* Turn to `google-merchant-center-promotions-shipping`. Promotion setup and checks, shipping rates, delivery times, return policies and regions all fall to this skill.

*Is the goal to see how products are performing?* The skill for that is `google-merchant-center-reports`. It covers clicks and impressions on products, price benchmarks, price suggestions, and the best-selling products and brands.